**Telling the agent where its files are**

Gabriel, a data journalist, gives his scheduled agent a code repository and an uploaded spreadsheet. His prompt says "search the disk until you find them" because he doesn't know where they land.

Claude Managed Agents deployments (beta) mount the entries of `resources` into each session's container at known defaults. A `github_repository` resource, which takes a `url` and an optional `checkout`, mounts at `/workspace/<repo-name>`. A `file` resource, which takes the `file_id` of a file previously uploaded via the Files API, mounts at `/mnt/session/uploads/<file_id>`. Either type accepts an optional `mount_path` that overrides its default.

```json
"resources": [
  {
    "type": "github_repository",
    "url": "https://github.com/example/elections",
    "checkout": { "type": "branch", "name": "main" }
  },
  {
    "type": "file",
    "file_id": "<file_id>",
    "mount_path": "/workspace/results.csv"
  }
]
```

With this in his `POST /v1/deployments` body, the repository is at `/workspace/elections` and the spreadsheet at `/workspace/results.csv`.